**Exact resource names for Claude Tag in Anthropic's Terraform provider**

> I tried `anthropic_slack_channel` and got nowhere. What are these resources actually called, and can anyone use them?

The names all begin with `anthropic_beta_claude_tag_`. A Slack channel is declared with `anthropic_beta_claude_tag_slack_channel`, and a Slack workspace with `anthropic_beta_claude_tag_slack_workspace`. They let you keep Claude's settings in Slack, known as Claude Tag, in Terraform configuration files.

Not everyone can use them. Anthropic's Terraform provider calls the Claude Tag API on your behalf, and that API is a beta, with the header `experimental-claude-tag-2026-10-21`, open only to Claude Enterprise organizations.